**Getting a Claude Code session to run at the model's default effort**

Launching Claude Code without an effort flag is only half of what a default-level run needs, since a level from low through xhigh chosen earlier with `/effort` carries into new sessions. When comparing low, default and max effort, the default run therefore takes two steps. First, create its folder and start Claude Code plainly:

```bash
cd .. && mkdir effort-default && cd effort-default && claude
```

Second, inside the session and before pasting the prompt, return effort to the model's own default by typing `/effort auto`.